**Q: Curious about an edge case in Claude Code agent view: if a background session has a turn with no readable text, does its row jump back to `Working`?**

It stopped doing that in Claude Code v2.1.205. Agent view, opened with `claude agents`, shows the state of each background session so that you can see what's running, what needs your input, and what's done. Before v2.1.205, a turn with no readable text flipped the session back to `Working`. From that release, such a turn began keeping the session's previous state, whatever it was before the turn.

Agent view is in research preview, so the interface may change as the feature evolves.